The Strand AI connector for Claude, which predicts spatial proteomics from H&E histology slides, covers these research tasks: uploading a de-identified whole-slide image, browsing samples and available markers, estimating credits before submitting, running or cancelling an inference job, and requesting cell segmentation. Results can be downloaded in either of two formats, OME-Zarr or OME-TIFF.